# Questions and Answers: Making Room on a Roadmap

*Which situations is the roadmap-update skill written for?*
The skill, from Anthropic's Product Management plugin, lists four: adding a new initiative and deciding what moves to make room, shifting priorities after new information comes in, moving timelines due to a dependency slip, and building a Now/Next/Later view from scratch.

*What does Claude need before adding an initiative?*
The skill tells Claude to gather seven details: name, description, priority, estimated effort, target timeframe, owner and dependencies. Claude is then to suggest where the item fits, judged against current priorities and capacity.

*On a Now/Next/Later roadmap, what does each place mean?*
Now is the current sprint or month, holding committed work whose scope and timeline carry high confidence. Next is the next 1-3 months, holding planned work that has been scoped and prioritized but not yet started, with good confidence in what and less in exactly when. Later is 3-6+ months away and directional: strategic bets with flexible scope and timing.

*What happens when existing items must change order?*
That is the reprioritize operation. The skill has Claude ask what changed, naming new information, a strategy shift, a resource change and customer feedback as possibilities.

*Is a scoring method required?*
No. Claude is told to apply a prioritization framework if it is helpful. The ones named are RICE (Reach x Impact x Confidence, divided by Effort), MoSCoW (Must, Should, Could and Won't have), ICE (a simpler score than RICE) and value-vs-effort.

*How can the user see the effect of a reprioritization?*
The skill tells Claude to show a before/after comparison.